`view` is the read command of the Claude API memory tool (`memory_20250818`), a client-side tool that lets Claude keep files under `/memories` across conversations. It shows a directory listing or a file's contents. If the requested file or directory does not exist, the recommended string for your handler, the application code that runs each command, is:

```text
The path {path} does not exist. Please provide a valid path.
```

Substitute the requested path for `{path}`. The wording is a recommendation, since Claude reads whatever text the tool result contains. The first `view` of `/memories` on an empty store is not an error.